**Adding more seats to a Claude Enterprise organization**

A Claude Enterprise organization that needs more seats than it started with can add them on a self-serve basis once initial setup is finished. The roles able to do this are Owner and Primary Owner. To add the seats, they open Organization settings, go to Organization and access, find Total seats, and click "Manage."